**Seeing what happens inside a Claude API request**

Spans from the Claude SDK end where the network begins. Model runs, server-side tools, context compactions and Managed Agents turns all happen inside the Claude API, which reports them as separate spans. To receive those, register an OTLP/HTTP endpoint and its headers as a telemetry destination. The limit is 10 destinations per organization, each covering all workspaces or a subset. Setup touches no application code, and non-SDK clients are traced along with SDK ones. This beta capability applies to the Claude API, not to Amazon Bedrock, Google Vertex AI or Microsoft Foundry.